Status 421 from an MCP server behind a Claude Enterprise MCP tunnel means that the server refuses the request's `Host` header. That header holds the host and port of the route's internal URL. To fix it, add the same host and port to the server's allowed hosts. For example, a route whose internal URL uses host `docs-mcp.example.corp` and port 8080 needs the entry `docs-mcp.example.corp:8080`.